**Q: A colleague told me that notebooks in the Claude Cookbooks should state their objectives at the start and come back to them at the end. Is that really in the guidelines?**

Yes, your colleague is right. The cookbook-audit style guide in the anthropics/claude-cookbooks repository tells authors to list two kinds of objectives upfront: Terminal Learning Objectives (TLOs) and Enabling Learning Objectives (ELOs). The author then maps them back in the conclusion. The guide's reason is that doing so "creates a learning contract with the user." In practice the objectives appear twice in a notebook: once in the introduction, as what the reader will be able to do, and again in the conclusion, which refers back to them.